**`index`, `queryVector` and `path` in `$vectorSearch`**

`index`, `queryVector` and `path` are fields of MongoDB's `$vectorSearch` aggregation stage, as used in the March 2024 Claude Cookbook tutorial on RAG with Claude and MongoDB (Python). `index` selects the vector search index and should correspond to the name entered when that index was defined. `queryVector` takes the embedding of the user query. `path` names the document field that contains the embeddings.

```python
"$vectorSearch": {
    "index": "vector_index",
    "queryVector": query_embedding,
    "path": "embedding",
    "numCandidates": 150,
    "limit": 5,
}
```